An empty-handed error greets the developer of a plant-identification app: the workspace won't save, the Claude Console names no failed checks, and the text never mentions Human Review. She had picked an Amazon S3 bucket to receive conversation records.

In Enterprise Frontier Safeguards (EFS, beta), that combination has a specific reading. When a bucket is selected under **Safety Case and Transcript storage**, no checks appear, and Human Review isn't mentioned, handle the error as a refusal under that setting.

Her first step is to read the names of the bucket's IAM roles. Names starting with `anthropic-efs-<RoleDigest>-` mean that the bucket can receive Transcripts and Safety Cases. Fixed names, such as `anthropic-efs-ingest`, mean that it can't, and saving again won't change the outcome. In that case she needs a new bucket, selected under both storage settings. On Claude Platform on AWS, she asks her Anthropic account team first.